Four items are worth gathering before setting up the AI Governance Plugin (`ai-governance-legal`) from Anthropic's claude-for-legal GitHub repository. They are a model inventory or approved tool list, the key vendor AI agreements, a single earlier impact assessment, and the AI or acceptable use policy. The advice is conditional, applying to whichever of these exist. With them at hand, the user starts setup through the cold-start interview:

```
/ai-governance-legal:cold-start-interview
```